**I thought Anthropic's Terraform provider was only for agents. Our platform team wants service accounts and identity federation in code too. Do we need something else?**

The same provider covers them. Besides its Managed Agents types, `anthropics/anthropic` (in beta) has organization resource types, including these:

- Workspaces: `anthropic_workspace`, `anthropic_workspace_member`
- Service accounts: `anthropic_service_account`, `anthropic_workspace_service_account`
- Federation: `anthropic_federation_issuer`, `anthropic_federation_rule`, `anthropic_federation_rule_workspace`
- External keys: `anthropic_external_key`

On the Claude API these need an organization-level credential, such as a login or federation profile with the `org:admin` scope. An Admin API key falls short for your case: of the types above, it covers only workspaces, workspace members and external keys. Check the Terraform Registry for any other types and for data sources.